# Decision guide: changing an employment-legal practice profile

The employment-legal plugin, part of Anthropic's claude-for-legal GitHub repository, keeps its settings in a practice profile, a configuration file written by the `cold-start-interview` skill. That skill's closing notes describe several ways to revise the profile after setup. The right one depends on the size and kind of change.

**Did a skill's output feel off?** Read the output before changing anything. According to the closing note, titled "Your practice profile learns", such a result usually means a position needs tuning, and the output will say which one. The note presents this as the way the profile improves with use of the plugins.

**Can the change be said in a sentence?** Say it. The note's examples are "update my playbook to prefer X" and "change my escalation threshold to Y", and it states that the relevant skill will write the change.

**Is it a quick change that is easy to make by hand?** Edit the config file directly.

**Is one part of the profile out of date?** Repeat the interview for that part alone, replacing `<section>` with the part concerned:

```
/employment-legal:cold-start-interview --redo <section>
```

**Does the whole profile need revisiting?** Leave off the section, and the same flag starts a full re-interview:

```
/employment-legal:cold-start-interview --redo
```

**Is the question about connected tools and not about answers?** Re-check what is connected:

```
/employment-legal:cold-start-interview --check-integrations
```

With this last flag the skill skips the interview, re-runs only its connection check, and rewrites the `## Available integrations` table in the configuration.